A team that shares one request configuration across several Claude integrations will find that the thinking part breaks in two places. One surface has nowhere to put it: Claude Managed Agents configures thinking on its own (adaptive, or extended with a fixed budget on Claude 4.5 models), and its agents have no such field. Another surface refuses a specific value: OpenAI SDK compatibility answers `"adaptive"`, the type that lets Claude determine whether and how much to think, with a 400 error. The piece to handle separately for each surface is the Messages API `thinking` field.